The `resource` and `scope` parameters of the token request both need checking when you verify a Claude Managed Agents workload authorization grant (a short-lived agent JWT, in beta). `resource` must identify an MCP server that this customer is allowed to use. The caller must be allowed the scopes listed in `scope`, such as `tickets:read`. If `scope` is absent, check that the caller is allowed your default scope.